**Making screen text sound like it belongs**

A pottery teacher reads the sign-up form drafted for her classes and winces. The headings are stiff, every word is capitalized, and one line tries to welcome students, explain the refund terms and promote a workshop all at once.

The frontend-design skill in Anthropic's claude-plugins-official repository gives Claude a compact standard for interface copy. The tone stays conversational, which the skill defines as plain verbs, sentence case, no filler, and tone matched to the brand and the audience. It closes the guidance with a rule about scope: let each written element do exactly one job.

On the pottery form, headings would switch to sentence case and drop the padding, the voice would suit a small studio and its students, and the overloaded line would be split so each piece handles one task.